A developer who moves a stateless chat loop to message threads (beta, header `message-threads-2026-08-12`) on the Claude Messages API has to stop resending the system prompt and tool definitions on every turn. They go out once, on the request that starts the thread, and any cache breakpoints attached to them travel at that same moment. From the second turn on, a request with `"thread": {"type": "continue", "previous_message_id": "<previous response id>"}` must omit them or it fails with a 400. The two fields under this rule are `system` and `tools`.